An IT administrator at a clinic group is reassigning a departing analyst's laptop. The analyst mentions that Claude remembered project details between sessions, and the administrator wonders where those details live.

They live on the laptop. The features are auto memory in Claude Code and project memory in Cowork. The group's Claude Enterprise organization has the HIPAA configuration applied, the setting that brings local Claude Code and Cowork sessions under its Business Associate Agreement (BAA) with Anthropic. Both kinds of memory are available and covered under the BAA, so members can use them with protected health information (PHI).

Memory stays on the member's computer until someone deletes it, and it isn't synced to the member's account. The administrator therefore has to delete it on the machine itself if it shouldn't remain there.